A platform engineer wants Claude Desktop users on her company's third-party (3P) deployment to look through repositories on the internal GitHub Enterprise Server, with no tools that change anything. She was about to assemble a connector herself.

Claude Desktop v1.25927.0, released on 2026-08-04, added a built-in GitHub connector for third-party deployments. She adds an entry to `managedMcpServers`, the managed connector list, sets `server` to `github`, and supplies the client ID of her own GitHub OAuth app, which must have the device flow enabled. Three subfields shape it. `host` points the connector at a GitHub Enterprise Server instance, `toolsets` chooses which toolsets load, and `readOnly` offers read tools only. Her case calls for `host` and `readOnly`. The connector is also configurable from the Setup window.